Logs from a driving school's Claude support chatbot show one pattern all week: learners ask what to bring to a first lesson, and the school's server does identical work from scratch each time. The developer would like replies to come back sooner and the call count to drop.

Caching in the chatbot's API service addresses both wishes. That service is the HTTP wrapper, built for example with Flask or FastAPI, that accepts the user input and returns the Assistant response. Implementing caching there can improve response times and can reduce unnecessary API calls. It is one of three characteristics that the service could have, together with Server-Sent Events (SSE) for real-time streaming to the client and context retention for users who navigate away and return.